**Why patch an object with nothing?**

Sending `{}` as a merge patch is how an existing object gets stored under the Agent Sandbox `v1beta1` API:

```bash
kubectl -n "$namespace" patch "$type" "$name" --type=merge -p '{}'
```

When self-hosted Claude Managed Agents leaves `v1alpha1` on GKE, each sandbox, sandbox claim, sandbox template and sandbox warm pool in every namespace receives it. If other applications rely on Agent Sandbox, their objects are migrated beforehand. One pass may not be enough: fix the reason for any refusal and loop again until all lines finish with `patched (no change)`. This is step 4, "Store every object as v1beta1."